**Q: My team wants a model for multi-step research and big refactors that an agent grinds through on its own. What should we look at, and are there strings attached?**

Look at Claude Opus 5.6, which Anthropic released on December 21, 2026 and built for long-running agentic coding and knowledge work. The model ID is `claude-opus-5-6`. At launch it cost $4 USD per MTok (million tokens) of input and $20 USD per MTok of output.

One condition comes with it. Claude Opus 5.6 requires 30-day data retention, and the exception is an organization that is eligible to use this model with zero data retention (ZDR). Confirm which case applies to your organization before you build on it.